**On the Advanced tab of our Keycloak client I mapped the provider to the realm's issuer URL. Is there a way to verify that this setting matters for grants from self-hosted Claude Managed Agents?**

Yes. That setting is the **Custom audience mapping** on the deployment's client, with a value such as `https://keycloak.example.com/realms/tickets`. Change the value, then have the test agent, whose user holds every scope's role, call a tool in a new session with a vault credential that has every scope. Look in the session's deployment log for an `answer` of `invalid_grant`. Restore the value, and make the same call in another new session, where it must work. The change can stop any agent while it's in place.